The `auto` permission mode was changed in version 0.3.353 of the Claude Agent SDK for TypeScript to show Claude two kinds of restrictions: the block rules from settings and the `disallowedTools` patterns. The change applied on every provider. Its stated purpose was to have Claude run into those rules and patterns less often.